**Code review: notification setup for Claude Code Remote Control**

A teammate submitted these notes for Remote Control, the feature that lets a phone or browser drive a Claude Code session on a local machine:

```bash
# Silence pushes at my desk; send CI failures to Claude
export CLAUDE_CLIENT_PRESENCE_FILE="$HOME/at-desk"
touch "$HOME/at-desk"
claude remote-control
```

**Comment 1: wrong mode.** `claude remote-control` starts server mode, and `CLAUDE_CLIENT_PRESENCE_FILE` applies outside server mode. Start an interactive `claude` session and run `/remote-control` in it.

**Comment 2: nothing deletes the marker.** The file stands for being at the machine. Configure a screen-lock listener or similar tool to handle both events:

```bash
touch "$HOME/at-desk"   # when the screen unlocks
rm "$HOME/at-desk"      # when the screen locks
```

**Comment 3: the scope is narrower than "silence pushes".** The variable skips pushes for permission prompts and questions. In `/config`, those come from **Push when actions required**. Proactive notifications have their own option, **Push when Claude decides**, and either or both can be on.

**Comment 4: CI failures need a different feature.** Remote Control pushes go from Claude to your phone, for example when a long-running task finishes, when Claude needs a decision, or when your prompt says `notify me when the tests finish`. Getting an external event to Claude is the job of Channels, which push events from Telegram, Discord, a similar chat app, or your own server to Claude running in the CLI on your machine. Install a channel plugin or build your own.